A sidecar script at a comic-book publisher was going to write a login token to disk for its lettering assistant on EKS. Kubernetes can do that natively.

On the EKS path of Workload Identity Federation for the Claude API, the pod sets `serviceAccountName` and declares a `projected` volume with a `serviceAccountToken` source whose audience is Anthropic. The container mounts the volume read-only and names the file for the Anthropic SDK. These are the relevant parts of the Pod spec:

```yaml
spec:
  serviceAccountName: inference-worker
  volumes:
    - name: anthropic-token
      projected:
        sources:
          - serviceAccountToken:
              audience: https://api.anthropic.com
              expirationSeconds: 600
              path: token
  containers:
    - name: app
      image: your-registry/inference-worker:latest
      env:
        - name: ANTHROPIC_IDENTITY_TOKEN_FILE
          value: /var/run/secrets/anthropic.com/token
      volumeMounts:
        - name: anthropic-token
          mountPath: /var/run/secrets/anthropic.com
          readOnly: true
```

The mount path plus `path: token` gives the file location. The container also sets its federation rule, organization, service account and workspace IDs as environment variables. This path works only inside a pod, on a cluster with an IAM OIDC provider enabled.